Anthropic's servers adopt a workspace's move to customer-owned storage (Enterprise Frontier Safeguards, beta) at different moments, so Sealed Safety Data can still land in Anthropic-managed storage after the first sign of success. Traffic that must be stored in your Amazon S3 bucket should be held back, with only non-sensitive test requests sent, until 10 minutes after new objects begin to show up. The objects that start this clock are those under `slab/` or `safeguards-data/slab/`.